Lena has inherited a Windows build machine from a colleague who left no notes. Before she runs anything in its sandbox, she wants to find out whether sandboxed commands can reach servers on that machine.

Anthropic Sandbox Runtime (srt), whose Windows support is alpha, reports this through its Windows helper binary:

```powershell
srt-win status
```

The loopback mode appears as `wfp.allow_loopback`, and when loopback is open the status also carries a `loopback_notice`. Two other places mention an open loopback in their warnings: the fence probe, which checks the sandbox's network restriction, and the dependency check. The identifier associated with that warning is `WINDOWS_ALLOW_LOOPBACK_EFFECT`.

Because the mode is set at install time and is machine-wide, what Lena sees is the mode that every session on that machine must ask for.